**The session restarted by itself after `retries_exhausted`**

*I saw an idle with `retries_exhausted`, sent nothing, and then my Claude Managed Agents session was `running` again. What started it?*

The server did. In Managed Agents (beta), `retries_exhausted` means that the agent's turn failed on an error. If a workflow run (a background execution of a program the agent wrote to run many agents) has ended and the agent hasn't yet read its result, the server begins a new turn with no input from you. The session's status goes back to `running` for that turn.

In this case, wait for the next idle event. A loop that exits on the first `retries_exhausted` stops before that automatic turn, so handle this stop reason deliberately in your client.